**Three API calls happen between my user's question and Claude's answer. Is that three countdowns or one?**

One. A task budget (Claude API beta, header `task-budgets-2026-03-13`) spans an agentic turn, which is everything Claude does in response to a user message that carries no tool results. Messages with `tool_result` blocks continue that turn. Anthropic's example has exactly your shape. Request 1 carries the user message, while requests 2 and 3 each resend the history with a tool result appended. Starting from a `total` of 100,000, the countdown reads about 95,000 after the first request, about 88,200 after the second and about 81,000 after the third. Only the model sees those figures, since responses include no remaining-budget field.